**Building the organization's IP allowlist before saving it**

The Claude IP allowlist (beta) is a single list for the whole organization. Any address missing from it loses access to the covered endpoints and to the Claude Console. Preparation has two steps. First, collect the public IPv4 and IPv6 addresses or ranges that traffic leaves from, for every network the organization uses. Second, have an organization admin add all of them and only then save. Home and mobile addresses deserve care, since they can change without notice. For Claude Managed Agents (beta), allowlisting works only on the first-party Claude API.